A "remove" button is the last piece of a hiking-guide builder, where trail authors hand GPS logs to a Claude agent. The developer copied the attach code, kept the run's ID as the second argument and swapped the method name.

The argument layout differs for removal. In Claude Managed Agents, the run is a session and each attached file is a resource with an ID beginning `sesrsc_`. Under `client.Beta.Sessions.Resources` (beta) in the Anthropic Go SDK, `Add` and `List` take the session ID positionally. `Delete` puts the resource ID in that position and moves the session ID into its params struct.

```go
// Session ID is positional
listed, err := client.Beta.Sessions.Resources.List(ctx, session.ID, anthropic.BetaSessionResourceListParams{})

// Resource ID is positional
_, err = client.Beta.Sessions.Resources.Delete(ctx, resource.ID, anthropic.BetaSessionResourceDeleteParams{
    SessionID: session.ID,
})
```

The button therefore needs both IDs.